**Q: Claude drafted my design system in Claude Desktop on 3P. Fastest way to install it? A teammate mentioned a save button that I don't see.**

Your teammate means **Save plugin**. In Claude Desktop on third-party (3P) 20.10192.0 or later, Claude can deliver a drafted design system as one file, and clicking **Save plugin** on that file's card adds it under **Settings > Design systems** on your computer. When the card lacks the button, add the design system's folder instead.

The same versions let you begin in Settings: open **Settings > Design systems**, click **New design system**, and select **Using Claude**.

Both **Save plugin** and **Using Claude** are unavailable where an administrator has set `userPluginUploadsEnabled` to `false`, which is one reason the button may be missing for you.